For a chess study tool that runs in the terminal, a hobbyist programmer wants two labeled sections on screen: how Claude weighed a position, and then the move it recommends.

On the Claude Messages API, the two parts arrive as separate blocks in `response.content`. Thinking, the reasoning that Claude does before answering, has hidden text by default, so the request asks for a summary. This Python script calls Claude Opus 5.6 and matches on `block.type`:

```python
import anthropic

client = anthropic.Anthropic()

response = client.messages.create(
    model="claude-opus-5-6",
    max_tokens=16000,
    thinking={"type": "adaptive", "display": "summarized"},
    messages=[{"role": "user", "content": "After 1.e4 e5 2.Nf3 f6, what should White play?"}],
)

for block in response.content:
    match block.type:
        case "thinking":
            print(f"Thinking: {block.thinking}\n")
        case "text":
            print(f"Answer: {block.text}")
```

A `"thinking"` block carries its summary in `block.thinking`, while a `"text"` block carries the answer in `block.text`. Thinking counts toward `max_tokens`, so the limit needs room for both.